Amara's Model Context Protocol (MCP) client reads tool and elicitation schemas with a small parser she wrote herself. It stumbles whenever a server sends a schema using `oneOf` or `anyOf`, and she is tempted to ask server authors to stop using them.

SEP-1613, the MCP proposal created on 2025-10-06 that made JSON Schema 2020-12 the default dialect, acknowledged this worry. The discussion of SEP-1330 (Elicitation Enum Schema Improvements) had raised some concern about the parsing complexity of advanced features like `oneOf` and `anyOf`. SEP-1613 answered that these features are part of the JSON Schema standard and are well supported by mature validator libraries.

Its suggested route is the one open to Amara: adopt a well-tested JSON Schema validation library, which lets an implementation balance standards compliance with its own parsing needs.